Roughly one in ten is the tolerable share of grader errors among outputs marked wrong in a Claude API eval. For example, if a developer reads ten failed outputs and three turn out to be valid answers, the scoring function needs repair before any full run. With that many errors, a comparison of prompts or models would in part reward whichever one lines up with what the grader overlooks. Reading a few failed outputs for this purpose is called spot-checking the failures.